**I'm listing failure cases for our tool that re-enables Claude API keys. I've covered the 400s for key limits. Does the call have any specific 403 codes?**

It has two. The Claude API's Enable API Key endpoint, `POST /v1/organizations/api_keys/{api_key_id}/enable`, can respond with HTTP status 403 and either `api_key_requester_unconfirmed` or `sandbox_egress_restricted`. Whichever one applies is given as the value of `error.details.error_code` in the response body, so match on that field, since the status is identical for both.

Added to the 400 codes you already handle, `org_api_key_limit_exceeded` and `workspace_api_key_limit_exceeded`, that makes four endpoint-specific codes. The general HTTP errors that any Claude API method can return are possible here as well.